A trade-show coordinator has a product clip that looks soft on the large screen at the booth, and he wants a higher-resolution version from the terminal.

The QuickDesign CLI (`@quickdesign/cli`) has an upscale command with the shape `quickdesign video upscale --video <url> --provider <topaz|bytedance> [--factor] [--wait] [-o path]`. The clip is passed as a URL, and the provider is either Topaz or ByteDance. He picks Topaz, waits for the job and saves the file:

```bash
quickdesign video upscale --video <url> --provider topaz --wait -o ./booth.mp4
```

Upscale jobs have their own tracking commands, separate from those for video generation. `video upscale-status <jobId>` checks once, `video upscale-wait <jobId> [--timeout] [-o path]` resumes polling on an upscale job, and `video upscale-history [--limit]` lists upscale jobs.